# How Claude Desktop on Windows picks an SSH client

In an SSH remote session, Claude Desktop connects from the user's device to another machine, called the host. A Windows device makes that connection through one of two clients: an OpenSSH client installed on the device, or the SSH client built into Claude Desktop. Claude Desktop's settings for the SSH client cover Windows devices as well.

An administrator chooses between the two with the `sshTransport` key, which has three states:

| `sshTransport` | Client that Windows uses |
|---|---|
| unset | OpenSSH for new hosts and new PCs |
| `system-openssh` | OpenSSH for every host |
| `builtin` | the built-in client for every host |

The unset row describes Claude Desktop 4.16336.0 or later. Earlier versions default to the built-in client.

Not every `ssh` program counts as usable. By default, Claude Desktop needs Microsoft OpenSSH, also known as Win32-OpenSSH, at version 9.4 or later, and the device's security software has to let it run. A second key, `sshClientPath`, changes which program matters: when it is set, that program is the one to check. If `sshTransport` is also `system-openssh`, the program can be a client that isn't Microsoft's.

Without `sshClientPath`, Claude Desktop searches in a fixed order. It takes the first usable client on the `PATH`, then looks in `%SystemRoot%\System32\OpenSSH`, and then in `%ProgramFiles%\OpenSSH`. A manual check follows the same order. Signed in as the user, open a Command Prompt and run:

```
ssh -V
```

A good result starts with `OpenSSH_for_Windows_` and shows 9.4 or later. Any other result means running `ssh.exe -V` in each of the two folders, the System32 one first.